**Q: Curious about this one: what personal project did Lovable's engineering lead use to push Opus 4.6, and how far did it get?**

Alexandre Pesant used a side project involving complicated subway mapping and itinerary logic, where he had hit a wall with previous models. He ran Claude Opus 4.6 with max effort turned up during early access, and Anthropic's February 9, 2026 article says the model pushed past the point where he expected it to stall. "It went further than others," Pesant said. He noticed a broader shift as well. With Claude Opus 4.6 able to use the browser and test on its own inside Lovable, he said, "you can feel a difference in autonomy."